`temperature`, `top_p`, and `top_k` are sampling parameters in Claude API requests, and all three should be omitted when the output needs to carry Anthropic's text watermark, the mark of AI-generated content. This instruction holds for Claude Opus 4.6, Claude Sonnet 4.6, Claude Opus 4.5, Claude Sonnet 4.5, Claude Haiku 4.5, and Claude Opus 3 (model access on request).